Hamish markets a garden-tool shop and keeps an eye on three other retailers that post how-to videos on YouTube. He wants them side by side: how large their audiences are and what they have put out lately.

The Windsor.ai for YouTube & Video plugin for Claude, made by Windsor.ai, has a command for this:

```
/competitor-channels
```

It compares public YouTube channels that the user follows in Windsor.ai, such as competitors. The comparison covers three things: subscribers, total views and the videos the channels published recently. Since the command works on public channels followed in Windsor.ai, Hamish needs to follow the three retailers' channels there first. The plugin's video-get-started component includes following public YouTube channels as part of setup. After that, running /competitor-channels in Claude gives him the read-only comparison.